**How much observability the Kubernetes agent example includes**

Teams that want to monitor agent pods and the gateway should expect little built in when they deploy Tier 3 of Anthropic's Claude Agent SDK hosting example from claude-cookbooks, where each session gets its own Kubernetes pod. Further observability is among the things its README says the example does not provide. What it does have is limited to what comes for free from `OTEL_EXPORTER_OTLP_ENDPOINT`.